**What the QuickNode connector covers**

The QuickNode connector, according to its Claude marketplace listing, supports four kinds of work from natural language. Users can manage endpoints across 80+ chains and 135+ networks. They can monitor logs and usage. They can configure rate limits and security controls. Finally, they can handle billing visibility. The listing presents all four as part of bringing enterprise blockchain infrastructure management into Claude through one connector.